A governance or best-practice pattern may come up when enterprise practitioners discuss their Model Context Protocol (MCP) deployments, but it gets written up only if it exposes something missing from the protocol. What those practitioners do produce is problem statements and structured recommendations, routed to the relevant Working Groups for specification work. This is how the MCP Enterprise Interest Group operates, because it exists to surface protocol-level requirements and does not keep a general catalog of best practices.